Claude, working in Claude Code, can answer questions about its own features and limitations. It can explain complex areas such as MCP integration, enterprise configurations, and advanced workflows, and specific questions draw detailed answers. For an answer taken from the current documentation, tell it to check the Claude Code docs:

```text
check the Claude Code docs: can Claude Code create pull requests?
```